A defense attorney takes over a case midway and needs to know what has been filed, in what order, and how the assigned judge and the other side's lawyer tend to act in cases like it. The Clio plugin for Claude covers this through docket analysis. She can review filings in US federal and state cases, have a procedural timeline built from them, and see how a judge or opposing counsel has handled similar matters. In practice she asks for the filings in her case, then for a timeline, then for the judge's and opposing counsel's history in comparable disputes. The plugin draws on Clio Docket, requires Clio Work, and its features and jurisdictions depend on her plan.